`binary` and `ubinary` are the `output_dtype` values that request single-bit quantization from supported Voyage AI embedding models. Each embedding value is reduced to one bit, and the bits are packed into 8-bit integers. `binary` returns those integers as `int8` (signed), and `ubinary` returns them as `uint8` (unsigned). Because every integer carries eight values, the returned list is 1/8 as long as the embedding's actual dimension.